**How do `--mcp-config` and `--strict-mcp-config` interact with servers our admin provides to Claude Code? I want to swap one out for a single run.**

It depends on whether `managed-mcp.json` is also deployed. Provided servers come from the `managedMcpServers` managed setting (v2.1.259 or later).

Without that file, a server you pass with `--mcp-config` under the same name replaces the provided one for that run, and your replacement is checked against `allowedMcpServers`. `--strict-mcp-config` leaves out provided servers along with every other configured server.

With a readable `managed-mcp.json` deployed, exclusive control applies. On a workstation, `--mcp-config` makes Claude Code exit at startup with `You cannot dynamically configure MCP servers when an enterprise MCP config is present`. `--strict-mcp-config` causes a startup exit on workstations and in cloud sessions.